An Investor Relations team that could turn from password resets and account statement queries to complex investment strategy questions is one outcome described in Anthropic's case study on Intercom. Behind the shift was Intercom's Claude-powered agent Fin: in three months, more than 50% of total support volume was automated at 95% response accuracy, and during seasonal support spikes Fin helped bring case volume down nearly 50% year-over-year. These results belong to the real estate investment platform Fundrise.